**Handling an export tool when the client can't receive files**

A user may ask Claude for an export from your product in a call that doesn't support file delivery. If the tool is still useful without the file, leave the download target (the object that tells Claude where to get the file) out of your response. Explain in `content` that no file was delivered, and add where the user can get it if you're able to. If the file is essential, skip the tool and send error `-32021`. This handling applies whenever a `tools/call` request to your MCP server omits `download` for the experimental extension `io.modelcontextprotocol/files`.